# Self-test: Kubernetes commands for the egress gateway

These questions cover `cma-egress`, the proxy between sandboxes and the internet in self-hosted Claude Managed Agents on Kubernetes.

**1. Which file and keys switch the sandboxes over?**
In `cma-values.yaml`, set `egress.mode` to `gateway` and add `egress.gateway` with four keys, leaving the other `egress` values alone. `serviceIP` is the IPv4 address you picked for the gateway from the Service range. `serverService` and `serverEgressService` name the server's two Services, `cma-server` and `cma-server-egress` in a new install. `apiServerCIDRs` lists the cluster's API endpoint, for example `203.0.113.10/32`.

**2. `kubectl get endpoints kubernetes -n default` shows a port other than 443. What follows?**
Set `egress.gateway.apiServerPort` as well, unless Amazon VPC CNI enforces network policy. In that case keep `443`, and append the `CLUSTER-IP` of `kubectl get service kubernetes -n default` to `apiServerCIDRs` as a `/32`.

**3. The upgrade stops on a `.spec.replicas` conflict. How do you recover?**
Scale the dispatcher to one replica, then retry:

```bash
kubectl -n cma scale deployment cma-dispatcher --replicas=1
helm upgrade cma kubernetes/chart --namespace cma -f cma-values.yaml --wait
```

**4. The 825-day certificate is close to expiry and `egress-ca.key` is gone. Is that a problem?**
No. While no session runs, redo the entire step that creates the certificate authority and the gateway key, which generates both again. End each of its four `kubectl create` lines with `--dry-run=client -o yaml | kubectl apply -f -`.

**5. What has to restart after that renewal?**
The servers in `cma-server` and the gateway in `cma`:

```bash
kubectl -n cma-server rollout restart deployment -l anthropic.com/role=server
kubectl -n cma rollout restart deployment/cma-egress
```